**Writing a validator for our budget form. Which `amount` values does a Claude Managed Agents budget accept?**

For a session budget in Claude Managed Agents (beta), the `amount` inside `max_list_cost` has to satisfy four rules. It must be a string, it must hold a whole number of US cents, it must have no leading zeros, and it must be greater than zero. So `"125"` ($1.25) and `"2500"` ($25) fit the format, while `"0"` and `"0125"` don't. Decimal forms such as `"25.00"` are rejected, so convert the dollars a user types into whole cents before sending. The field is a string rather than a number on purpose: that way no float rounding is ever applied to the cap.